**Comparing Three Zoom Phone API Problems**

The Zoom Plugin, a partner-built Claude plugin for Zoom integrations in the anthropics/knowledge-work-plugins repository, has a Phone troubleshooting guide that separates three API-side problems by symptom. Each symptom points to a different part of the integration.

| Symptom | Where the guide's checks focus |
|---|---|
| OAuth works, but calls return 401 or 403 | Authorization |
| Data fields are missing after migration | Field names, endpoint paths and webhooks |
| A call handling patch fails | The target and contents of the request |

A 401 or 403 after a working OAuth flow leads to questions about access. The guide asks whether the app holds the required scopes and was re-authorized, whether the refresh flow works so that the access token is current, and whether the app type and account context are the right ones.

Missing fields after migration lead to questions about leftovers from the older design. The code may expect only the old fields, `call_logs` and `call_path`. The endpoint path may still aim at legacy call log URLs. The webhook processor, the code that handles incoming Zoom Phone events, may lack support for `call_element_id` fields.

A failed call handling patch leads to questions about what was sent. The guide lists four: whether the target type for `extensionId` is correct, whether the payload subsetting fits the endpoint context, whether phone numbers use E.164 format where it is required, and whether enum and action values are valid for the current API version.

Version drift appears in two of the three lists, as old field names and legacy URLs in the migration case and as enum or action values in the patch case.